**Worked example: an activity panel for background work**

A developer uses the Claude Agent SDK for TypeScript to build a panel that answers one question: what is still running? The session researches a topic with 30 independent subagent jobs, runs a slow build, and invokes a skill.

Her first idea is to add a row on `task_started` and remove it on `task_notification`. That approach pairs edges, the start and end events. She chooses the `background_tasks_changed` system message instead, which version 0.3.203 added. It carries the full set of live background tasks on every membership change, so she overwrites the panel's list each time one arrives.

The number of subagents running at once never reaches 30. Version 0.3.217 introduced a cap on concurrently running subagents with a default of 20, and she would set `CLAUDE_CODE_MAX_CONCURRENT_SUBAGENTS` to change it.

One subagent appears idle. Its `tool_progress` messages carry `subagent_type` and `subagent_retry`, optional fields from 0.3.214 that let a client show a subagent waiting out an API rate-limit retry. The row now reads "retrying after rate limit".

The build hits its timeout and is moved to the background automatically. `BashToolOutput` has `timedOutAfterMs` set, a field that 0.3.210 added for this case, so the panel explains why the command went to the background.

Finally, the forked skill's `SkillToolOutput` reports `background: true`. Version 0.3.218 began setting that flag when a forked skill was dispatched as a detached background agent, and the panel labels the skill accordingly.